**Whether the Claude API answered decides the PHP exception**

When the API replies with an error, either as an error response or as an error event inside a stream, the PHP SDK throws something that `APIStatusException` catches. A status without a dedicated class is picked out there by comparing `status`. When the connection fails before a response or the client times out, catch `APIConnectionException`. One clause for both groups uses `APIException`, though a dropped stream falls outside it.

```php
try {
    // Claude API call
} catch (\Anthropic\Core\Exceptions\APIStatusException $e) {
    if ($e->status === 402) {
        // billing issue
    }
}
```